Workspaces can seem to be missing from a usage report on Claude Platform on AWS, because each call to the beta Usage and Cost Analytics API covers just the workspaces in its endpoint's region. Those AWS calls are allowed by the IAM actions `ListAccountCost` and `ListAccountUsage`. On Claude Models on Google Cloud (Anthropic managed), requests use the organization-level base URL, and the caller needs `costAnalytics.list` to read `/cost` and `usageAnalytics.list` to read `/usage`.